The agent in Simple Chat App, a Claude Agent SDK demo in the GitHub repository anthropics/claude-agent-sdk-demos, has access to eight tools: Bash, Read, Write, Edit, Glob, Grep, WebSearch and WebFetch. The app's README points out that the agent can reach tools like Bash, file system operations and web requests, and gives this as the reason to consider moving the SDK into a separate container or service for production use.